**Briefing: where `/analyze` checks its own results**

The `/analyze` skill in Anthropic's Data Analyst plugin gives Claude a six-step workflow for data questions: understand the question, gather data, analyze, validate before presenting, present findings, and visualize where helpful. Instructions about data quality appear at three points in that sequence.

**During data gathering.** When a data warehouse MCP server is connected, so that Claude can query the warehouse directly, the skill has Claude explore the schema for relevant tables and columns, then write and execute SQL. A failed query is to be debugged and retried, with attention to column names, table references and dialect-specific syntax. Results that look unexpected call for sanity checks before the work proceeds.

**Before presenting.** The fourth step lists five validation checks, each phrased as a question:

- Row count sanity: "Does the number of records make sense?"
- Null check: "Are there unexpected nulls that could skew results?"
- Magnitude check: "Are the numbers in a reasonable range?"
- Trend continuity: "Do time series have unexpected gaps?"
- Aggregation logic: "Do subtotals sum to totals correctly?"

Should any check raise concerns, the instruction is to investigate and note caveats.

**In the deliverable.** For a formal report, the skill's most comprehensive level, caveats, limitations and data quality notes form one of five required parts. The report opens with an executive summary of key takeaways, followed by a methodology section that explains the approach and data sources, and then detailed findings with supporting evidence. The caveats come next, and recommendations with suggested next steps complete the report.